A developer is building an agent that migrates old database schemas. Partway through a task it sometimes reaches a hard design decision. Her workaround is to end the task, send the question to another model from her own code, and paste the answer back in as a new message.

Claude Managed Agents has an advisor feature for this. A session can be given an advisor that it consults mid-turn, so the second opinion arrives during the turn. The setting sits inside the `multiagent` configuration, the part of the agent that covers multi-agent behavior:

```
advisor: {type: "enabled", model}
```

The `type` is `"enabled"`, and `model` specifies the model that the advisor uses. With this in place, she can remove the hand-built relay and let the migration session consult its advisor while it works.